A developer's manuscript-analysis service checks word counts before sending a book series to Claude. His rule, written for an older model, lets through anything under 750,000 words. After moving to a model newer than Claude Opus 4.7, he needs to know whether a 700,000-word series still fits in a 1M-token context window.

The ratio of words to tokens depends on the tokenizer, the component that splits text into tokens. On the current tokenizer, introduced with Claude Opus 4.7, 1M tokens holds roughly 555k words or 2.5M Unicode characters. Models that came before it fit about 750k words in the same 1M tokens, which is where his old rule came from. A 700,000-word series is well above the current estimate, so his check should use about 555k words, treated as a rough figure.